An amateur football league builds its fixtures with an agent, on a host that sometimes crashes after claiming a job. The volunteer maintainer plans a cleanup script for abandoned jobs and is unsure who should announce that a job is over.

The work poller for self-hosted Claude Managed Agents has an option for each concern. A claimed work item is leased to a worker, and `reclaim_older_than_ms` re-claims items whose lease belongs to a dead one. `auto_stop` posts a stop signal after the poller's iterator exits. Whenever the launched container makes the stop call itself, `auto_stop` should be `False`.

```python
client.beta.environments.work.poller(
    environment_id=environment_id,
    environment_key=environment_key,
    reclaim_older_than_ms=2000,
    auto_stop=False,
)
```

That is the Python SDK form. The same setting applies when items go to `handle_item()`, which force-stops the item on its own.